**Q: I saw a Grafana Cloud plugin in the Claude marketplace. What does it actually let Claude do?**

Its marketplace listing says the Grafana Cloud plugin connects Claude directly to your Grafana Cloud stack. Once connected, Claude can query four kinds of data in that stack: metrics, logs, traces, and profiles. The listing names two further uses, which are investigating incidents and acting on dashboards and alerts. That means the plugin is presented as covering changes as well as lookups, and its one-line summary reflects both sides: "Query metrics, logs, and traces and manage dashboards and alerts".